A support lead at an online learning platform, Amara, sees a monitor still glowing red and asks the incident channel how long students have been affected. The alert's colour suggests the trouble is ongoing.

The `incident-investigate` checklist in Anthropic's claude-tag-oncall plugin separates a monitor's evaluation window, the span of data it judges, from how long the condition really lasted. Its example is a monitor with a 15-minute window that can still be red ten minutes after a two-minute blip ended. The instruction is to read the raw series at native resolution and state how long the condition actually held.

A related item, "Already over", says to check whether the signal has recovered before starting the investigation. If it has, say so immediately, and then decide whether it still needs explaining. Amara's answer should be the measured duration plus whether the problem has ended.